Canvas-design, Anthropic's visual art skill in the anthropics/skills repository, treats text as a contextual element. Text is always minimal and visual-first, but Claude is told to let context decide whether that means whisper-quiet labels or bold typographic gestures. The skill's example is that a punk venue poster might have larger, more aggressive type than a minimalist ceramics studio identity. It adds that "most of the time, font should be thin."